Tomás, the office manager at a veterinary group, was asked to let staff sign in to Claude with their Google work accounts. Before booking time for it, he wants to know whether he can do the job alone or needs to pull in colleagues.

Setting up Google Workspace single sign-on (SSO) for Claude has three access requirements. On the Claude side, the person needs the Owner or Primary Owner role on a Team or Enterprise plan, or the Admin role in a Console organization (which must also have a parent organization). On the Google side, Google Workspace Super Admin access is required. Finally, the company's domain must already be verified in the Claude organization's settings. If Tomás is an Owner on the Team plan but lacks Super Admin rights in Google Workspace, he needs someone who has them, and domain verification comes before the Google configuration.